**I'm new to this and trying to picture what an agent can do on my phone. Which tools come with Android-MCP?**

Android-MCP, an MCP server that bridges AI agents and Android devices, comes with pre-built tools for mobile automation. Its Claude marketplace listing calls this a "Rich Toolset for Mobile Automation" and says the tools cover gestures, keystrokes, capture, device state and more. Nine tools are listed by name:

- Click
- Snapshot
- LongClick
- Swipe
- Type
- Drag
- Press
- Notification
- Wait

These are the tools available to an agent built on a large language model when it takes on the kinds of task that the listing mentions, namely app navigation, UI interaction and automated QA testing.